**Design note: a realistic input schema for a Claude tool**

Anthropic's "Build a tool-using agent" tutorial for the Claude API uses `create_calendar_event` as its example tool while it grows a calendar agent over five standalone rings, one added concept per ring, from a lone tool call up to a hand-coded agentic loop and then the tool runner SDK abstraction. The tool was given a structured schema so that readers see Claude handling realistic input shapes instead of one flat string.

A tool definition travels in the Messages API request's `tools` array. Its `name` identifies it, its `description` says what it does, and its `input_schema` describes the arguments in JSON Schema. Here is the definition in Python:

```python
{
    "name": "create_calendar_event",
    "description": "Create a calendar event with attendees and optional recurrence.",
    "input_schema": {
        "type": "object",
        "properties": {
            "title": {"type": "string"},
            "start": {"type": "string", "format": "date-time"},
            "end": {"type": "string", "format": "date-time"},
            "attendees": {
                "type": "array",
                "items": {"type": "string", "format": "email"},
            },
            "recurrence": {
                "type": "object",
                "properties": {
                    "frequency": {"enum": ["daily", "weekly", "monthly"]},
                    "count": {"type": "integer", "minimum": 1},
                },
            },
        },
        "required": ["title", "start", "end"],
    },
}
```

Three schema features appear together. The array is `attendees`, a list of email-formatted strings. The nested object is `recurrence`, whose `frequency` lists three allowed values and whose `count` is an integer of at least 1. Optional fields come from the `required` list: it names only `title`, `start` and `end`, so `attendees` and `recurrence` can be omitted.

The description and the schema have separate jobs. Claude weighs the description together with the user's request when deciding whether a call is warranted, and the schema defines the arguments for that call.